**Glossary: telling the Claude platform names apart**

Several Claude offerings have similar names. Feature support is recorded per platform as GA, beta, not supported, or unconfirmed (not verified either way), so confusing two names leads to wrong assumptions about what works.

**First-party Claude API (1P).** Anthropic's own API surface.

**Claude Platform on AWS (P-AWS).** Anthropic operates this platform, and it has same-day parity with the first-party Claude API. It is a different product from Amazon Bedrock. For example, web fetch is GA on P-AWS and not supported on Bedrock.

**Amazon Bedrock.** A third-party platform on which the endpoint matters as well as the platform. Claude Opus 5.6 and Claude Sonnet 5.6 are served there only through `bedrock-runtime` (unless the docs add Mantle), so that endpoint's list of missing features needs to be checked for both models.

**Google Cloud Vertex AI.** A third-party platform. Anthropic's docs refer to Claude on Vertex AI as "Claude Models on Google Cloud (Google managed)".

**Microsoft Foundry.** A third-party platform with two hosting options, Hosted on Anthropic and Hosted on Azure. Claude Sonnet 5.6 comes in both, while Claude Opus 5.6 comes only as Hosted on Anthropic.

Those five entries are the platforms for which availability is compared side by side. One further name stands outside that comparison:

**Claude Models on Google Cloud (Anthropic managed).** Only the words in parentheses distinguish this name from the Vertex AI one, but it is a separate offering. What Vertex AI supports does not tell you what the Anthropic managed offering supports, so its availability has to be looked up separately.